**Troubleshooting: connections, errors and fetched pages in Claude Code**

**Symptom: a response stops arriving partway through.**
Before Claude Code 2.1.105 (April 13, 2026), a stalled API stream could hang indefinitely. That release made a stream abort after 5 minutes with no data and retry as a non-streaming request. Run `claude --version` to see which version you have installed.

**Symptom: a limit message appears and its cause is unclear.**
Version 2.1.108 (April 14, 2026) reworked error messages so that a server rate limit was distinguished from a plan usage limit. Read the message to learn which one you hit. For 5xx and 529 errors, that release added a link to status.claude.com. It also made an unknown slash command suggest the closest match.

**Symptom: connections pass through an enterprise TLS proxy.**
Version 2.1.101 (April 10, 2026) began trusting the operating system's CA certificate store by default, so such proxies worked without extra setup. Check whether this setting is present, because it limits Claude Code to its bundled certificate authorities:

```bash
CLAUDE_CODE_CERT_STORE=bundled
```

**Symptom: a fetched web page yields styling code rather than its text.**
CSS-heavy pages used to exhaust the content budget of the `WebFetch` tool before the actual text was reached. Version 2.1.105 addressed this by having `WebFetch` strip the contents of `<style>` and `<script>` elements from the pages that it fetched.